**Allow for this task** stops Claude from asking again about the same kind of design or deck change within a task in Claude Desktop on third-party (3P). In 20.10192.0 or later, the choice for creating and saving survives an app restart, and survives the same user signing out and in again. It ends when the task is deleted or another person writes in the task. Where the sign-in doesn't name the user, as with an API key, signing out also ends it. The choice for uploads ends at the latest when the app quits, which before 20.10192.0 applies to every choice.